Mizuho Financial Group is redesigning its banking operations on the premise of AI, according to the description of its session at Code with Claude. That description draws a contrast with a narrower approach, in which generative AI is used only to make work more efficient. Mizuho's effort is presented as going further than that, with AI taken as the starting assumption for how banking operations are designed.